Rate states in the Claude for Manufacturing plugin number four, and each commercial rate in the `## Plant rates` file carries exactly one. Set in environment holds only the variable name, with the value read at run time. Confirmed holds the value, who gave it and the date, and is written only after an explicit yes on the approval draft. Placeholder holds the value and its assumption, marked "not confirmed". Not set means nothing to price on, and the gaps list names it.

```markdown
- **Labor rate:** confirmed 71.00/hr - given by Pat Doyle, 2026-10-02
- **Downtime cost per hour:** not set - see gaps
```